**Writing a rubric that grades cleanly**

Vague criteria produce noisy grading, so a rubric should hold between three and six explicit checks that can each be graded alone. If a past result is known to be good, the criteria are drawn from what makes it good. That markdown rubric joins `description` and `max_iterations` to form an Outcome in Claude Managed Agents. Gathering it is the role of Q2 in the launch-your-agent skill, which is held back until the job is clear and is asked in the "Outcome & evals" step.